**Q: Reviewing a pull request that reroutes a customer away from EFS. The author stripped the user profile ID from the requests and says the customer's key still applies. Approve?**

Both points need fixing. When a customer leaves Enterprise Frontier Safeguards (EFS) on Claude Platform and you send their requests through the workspace without EFS, those requests keep carrying the customer's user profile ID, so the ID goes back in.

The assumption about the key is wrong too. The workspace without EFS doesn't use the customer's own bucket or key. It applies its own settings for storage, retention and Anthropic Human Review. If this customer holds their own bucket, ask them before the change ships and their traffic moves.